Orders for photo books and wall prints generate steady mail at an online print lab, where a developer sorts messages with the Claude API, the Python SDK and `claude-haiku-5-5`. After each misroute she adds another `if` statement that overrides the returned category, and the overrides now conflict with one another.

When the same kinds of tickets go wrong repeatedly, consider handling them in the classification prompt, with explicit instructions or examples showing how Claude should treat each edge case. Three scenarios commonly cause misclassification: customers who hint at a need without stating it, emotion that draws attention away from the intent (what the customer wants), and a single ticket that raises several issues. That list is not complete, since a deployment might have cases unique to it. For the print lab, one could be telling a color complaint apart from shipping damage.